The Salesforce Development plugin has three software prerequisites: the Salesforce CLI, Node.js LTS, and Python 3.8+. With those installed, the developer authorizes the Salesforce org by running this command:

```
sf org login web
```

The remaining steps in the plugin's Claude marketplace listing are to install the plugin itself and then open a Salesforce DX project, where prompts can be tried.